**`BetaMemoryTool20250818DeleteCommand` and `BetaMemoryTool20250818RenameCommand` (Claude Platform, beta Messages API)**

`BetaMemoryTool20250818DeleteCommand` is the memory tool's `delete` command in the beta Messages API. It takes a single `path`, naming the file or directory to delete. `BetaMemoryTool20250818RenameCommand` is the `rename` command, which takes two paths: `old_path`, the current path of the file or directory, and `new_path`, the path it should have afterwards.

```json
{ "command": "delete", "path": "notes/old.txt" }
```

```json
{ "command": "rename", "old_path": "notes/plan.txt", "new_path": "notes/final.txt" }
```